# Worked Example: Mapping a Drug Question to Amass Search Tools

Suppose an analyst wants to use Claude with the Amass Connector, a life sciences connector from the Claude marketplace, to learn how a particular drug works and where it has been studied. The request touches workflows named in the connector's listing, which include drug and target discovery and clinical trial landscape analysis, along with scientific literature reviews and gene, target and biomarker exploration.

**Step 1: review the search tools.** Amass organizes its data into six collections called "Cores," and each has one search tool:

```
search_amass_biomedcore_records
search_amass_drugcore_records
search_amass_genecore_records
search_amass_patentcore_records
search_amass_regulatorycore_records
search_amass_trialcore_records
```

**Step 2: place the question about the drug itself.** How the drug works is a matter for DrugCore, whose search tool is `search_amass_drugcore_records`. The listing reports 22K+ harmonized drugs and molecules there, of which 5,200+ are approved. The data covers mechanism of action, modality, targets, development stage, synonyms, structures and ChEMBL relationships.

**Step 3: place the question about its trials.** Where the drug has been studied belongs to TrialCore, searched with `search_amass_trialcore_records`. According to the listing, it holds 1.2M+ clinical trials from ClinicalTrials.gov and international registries (ChiCTR, CTRI, EU-CTR, JPRN, IRCT and more).

**Step 4: note the links.** The listing describes TrialCore's trials as linked to drugs, diseases, publications and regulatory outcomes. The link to drugs is the one that joins the two halves of the analyst's question, and the others point toward publications and regulatory results if the analysis widens.